**Finding out which call a policy denial stopped**

A Claude Code auto mode denial marked `[Unauthorized Access]`, or another broad policy name from the server-side classifier, tells you a category but not what Claude tried to do. There are two places to see the actual call. One is the conversation, where the tool call appears. The other, in your terminal session, is the permissions dialog: type `/permissions` and check the **Recently blocked** tab.